# Troubleshooting `runc` sandboxes in self-hosted Claude Managed Agents on Kubernetes

These entries cover installs that use, or used to use, `runc`, the standard container runtime, for agent sandboxes. Start any investigation by running a session so that a sandbox exists, then run both checks:

```bash
kubectl get runtimeclass runc
kubectl -n cma get pods -l anthropic.com/role=sandbox \
  -o custom-columns=NAME:.metadata.name,RUNTIME:.spec.runtimeClassName,NODE:.spec.nodeName
```

A working `runc` setup reports `runc` as the handler of the RuntimeClass, the Kubernetes object that selects a sandbox pod's runtime and nodes. It also lists the session's pod with `RUNTIME` set to `runc` and `NODE` set to one of your sandbox nodes.

## A sandbox pod is on a node with other workloads

Look at the `runc` RuntimeClass definition. If its `scheduling` block was dropped, sandboxes are free to run beside other workloads. Restore the block, with its `nodeSelector` and toleration for `cma.anthropic.com/sandbox-node`, in `runc.yaml` and run `kubectl apply -f runc.yaml`.

## The `gvisor` class is gone after an upgrade on Amazon EKS

This is expected. On an EKS install that already existed, the `helm upgrade` that moves sandboxes to `runc` removes that class. Schedule the upgrade for after you are done with the sessions that rely on `gvisor`.

## Some sessions still run under `runc` after a move to gVisor or Kata

Changing to a sandboxed runtime does not move sessions that started earlier. They continue under `runc`. End them by archiving them, and copy out the files you want to keep beforehand, because archiving a session deletes its `/workspace` volume.